"Authenticate your requests" is the procedure that supplies the credential for a company using the Admin API to connect its bucket and create its Enterprise Frontier Safeguards (EFS) workspace on Claude Platform. Those two tasks, steps 3 and 4 of the setup for offering EFS to customers, follow the Admin API steps for customer-owned storage. The credential used for onboarding calls is a different one and is not to be used for them.